Harvest season pushed a wine distributor to run as many connector instances as it is allowed for Claude's link to its cellar inventory, and it can't drop any. Now a developer has to deploy one more route through the Helm release.

For an MCP tunnel in Claude Enterprise, a new route or setting is deployed by applying a change to the install. An extra step applies on Helm when the install must run at the tunnel client limit: change the rollout strategy. The distributor meets both conditions, since it uses Helm and has to stay at the limit, so the developer's plan includes the rollout strategy along with the new route.

Helm commands for the tunnel use `values.yaml` and the name `mcp-tunnel`. An install with another name substitutes that name in each step and command.